# Comparing the Three Authorization States of a Zoom App

What a Zoom App can learn about a participant, and what it can do, depends on that participant's authorization state. The guest mode example in the partner-built Zoom plugin for Claude lays out three states in sequence: Unauthenticated, then Authenticated, then Authorized. They differ in who occupies them, in what the Zoom Apps SDK method `getUserContext` returns, and in how far the APIs can be used.

| State | Who is in it | `getUserContext` returns | API use |
|---|---|---|---|
| Unauthenticated | External guests with no Zoom account | Minimal data, no user ID | Very limited |
| Authenticated | Zoom users who haven't authorized the app | Name and role, no personal data | Read-only context |
| Authorized | Users who authorized the app | Full user data | All APIs |

**From Unauthenticated to Authenticated.** A Zoom identity separates the first two states. An unauthenticated guest lacks one and gets a limited UI, and the app receives no user ID for that person. An authenticated user has a Zoom identity, so the app sees a name and a role and can call `promptAuthorize` to ask for authorization. Personal data is still withheld at this stage, and the app is confined to read-only context.

**From Authenticated to Authorized.** The second step turns on the user's authorization of the app and the OAuth tokens that come with it. Only in the Authorized state does `getUserContext` return full user data, and only there does the user have full app access with every API available.